Keeping an agent's actions accurate is the goal that GitLab's Claude Marketplace listing ties to grounding the agent in repo data, dependencies and current project context. For the Claude-powered agents orchestrated with GitLab Duo Agent Platform, the listing credits a separate named product with supplying that grounding. That product is GitLab Orbit.